**Q: If a graphic organizer disappears later in a worksheet, the k12-lesson-differentiation skill adds a little note telling kids to try it alone, right?**

It instructs the opposite. In Anthropic's `k12-lesson-differentiation` skill, the social studies reference tells Claude not to announce scaffold removals to students. A scaffold is a support such as an organizer or annotation frame. When one appears in Task 1 but not in Task 3, its absence is silent, with no label, aside or comment. The reference gives two examples of wording to avoid: "(No annotation frame this time)" and "Try it without the organizer". The scaffold simply does not appear on the later task, so students meet that task on its own terms. This instruction belongs to rule R6, "Invisible modifications."